Stakeholders see one consistent brief format, whoever runs the program, when all campaign owners start from the same template, brand voice, and metrics framework. Claude Cowork can package those standards for reuse and sharing with teammates. A user spends a few minutes explaining their rules to Claude, asks it to turn what has been done in the task so far into a skill, checks the result, and saves it if that hasn't happened yet. In Claude Academy's example, the skill is named /campaign-brief.